# Troubleshooting: surprises after accepting an MCP elicitation (Claude Managed Agents on Amazon Bedrock, beta)

These entries apply after your application has answered an `agent.mcp_elicitation` event, which is an MCP server's request for a person to act, by sending a `user.mcp_elicitation_response` of type `accept`.

**No new `agent.mcp_tool_use` event appears.** This is expected. The service repeats the MCP tool call with identical input and does not write a second tool-use event for it.

**The tool's change shows up twice.** The first call had already changed something before the MCP server asked for the person's action, and the repeated call changed it again. `accept` always carries this possibility.

**The tool call ended with an error result although you accepted.** Check whether the configuration changed during the wait. The service does not repeat the call when the tool is by then removed or disabled, or when the `mcp_servers` entry with that name has changed. In each case the call ends with an error result.

**Another `agent.mcp_elicitation` arrived.** Sending `accept` does not show that the consent went through. That knowledge sits with the MCP server alone, and the server may ask again. Show the new request to the person and answer it.

**The answer is missing from a child thread's events.** Look in the primary thread's stream, which is where the `user.mcp_elicitation_response` event is written. Its `session_thread_id` holds the id of the child thread that waited.

**`session_thread_id` is null.** There are two explanations. Either the primary thread made the call, or you are reading the response to your send-events request, where the field can be null for an answer that the service did not apply. The event list holds only the answer that was applied.